A grocery wholesaler's finance lead has 50,000 order rows and wants a one-file report that opens in a browser. Her first idea is to put every row into the file and let the browser add them up.

The build-dashboard skill, part of the data plugin in Anthropic's knowledge-work-plugins repository, recommends the opposite for large datasets: pre-aggregate, meaning compute the summaries first and embed only those. Its illustration replaces the raw array with 12 monthly rows, 10 product rows and a set of KPI (headline number) totals:

```javascript
// DON'T: embed 50,000 raw rows
const RAW_DATA = [/* 50,000 rows */];

// DO: pre-aggregate before embedding
const CHART_DATA = {
    monthly_revenue: [
        { month: '2024-01', revenue: 150000, orders: 1200 },
        { month: '2024-02', revenue: 165000, orders: 1350 },
        // ... 12 rows instead of 50,000
    ],
    top_products: [
        { product: 'Widget A', revenue: 45000 },
        // ... 10 rows
    ],
    kpis: {
        total_revenue: 1980000,
        total_orders: 15600,
        avg_order_value: 127,
    }
};
```

The skill's size table calls for embedding only aggregated data at 10,000 to 100,000 rows.